**The life of an outside invitation to an artifact**

A member of an organization can invite an email address from outside the organization to a Claude artifact. The Compliance API activity feed, read with `GET /v1/compliance/activities`, follows that invitation through four activity types, all recorded in the artifact owner's organization.

The story opens with `claude_artifact_invite_created`, written when a member invites or re-invites an outside address. The inviting member is the actor. The activity carries `claude_artifact_id`, `claude_artifact_invite_id`, `role` and `invitee_email`, which is the address the invitation was sent to.

When the outside person accepts, the feed gains `claude_artifact_invite_accepted`. Its `invitee_user_id` is the tagged user ID of the outside account that accepted, and its `role` is the access level the invitation grants, such as `reader`.

A member may later change that access level, which produces `claude_artifact_invite_role_updated` with that member as the actor. This activity is not tied to acceptance: it appears for an invitation that is still pending as well as for one already accepted.

Withdrawal produces `claude_artifact_invite_revoked`. The member who withdrew the invitation is the actor, and any access that the invitation had granted is removed. Here `role` is the level the invitation granted. If nobody had accepted before the withdrawal, `invitee_user_id` is absent.

One value ties the four types together. The `claude_artifact_invite_id` on the created activity is repeated on the accepted, role-updated and revoked activities for the same invitation. Inviting the same address again later reuses that ID, with one exception: the ID does not carry over to the re-invitation if the invitation was accepted with an account that has a different address.